New cooperatives sign up for a crop-planning assistant at all hours, so an unattended service must register each one with Anthropic. Its machine identity has a role in just one workspace, and the developer wonders whether it must be granted access across the whole organization.

The records being created are user profiles, which let Anthropic distinguish one end customer's Claude API traffic from another's. A credential that belongs to a service account can create and manage them with either the developer or the admin role, and that role can be held in the organization or in the workspace. A workspace-level developer role therefore satisfies the rule.

The service calls `POST /v1/user_profiles` with an access token that has the `workspace:developer` scope, for example from Workload Identity Federation. A person's credential follows a different rule: developer, admin, owner, or primary owner in the organization.